**Why this email client belongs on a personal machine**

Email credentials kept in plain text environment variables, no authentication and no multi-user support are the reasons Anthropic gives for running one of its demo applications only locally. The warning rules out production deployment and use at scale. The application in question is the Email Agent Demo in the claude-agent-sdk-demos repository, an email client built to show AI-powered email management with Claude and the Claude Code SDK. The `action-creator` skill, which writes one-click action templates, ships inside this demo.